**`anthropic.tool_use <tool>`**

`anthropic.tool_use <tool>` is the OpenTelemetry span for each use of two kinds of tool: a server tool on the Claude Messages API, and a tool from the agent toolset of Managed Agents. The `<tool>` part is the tool's name. Agent toolset tools are run by the API, with one exception: in a self-hosted sandbox, the environment worker runs them.